# Comparison: Repurposing a Post and Extending a Theme

The social-content-engine skill in Anthropic's Small Business plugin gives Claude two ways to build on content that already exists. Each holds some elements fixed and changes others.

| | Repurposing across channels | Extending when the owner asks for "more" |
|---|---|---|
| Begins with | An approved design | Existing themes and what performed |
| Kept | Photo, brand treatment, core claim | The shape of what performed |
| Changed | Caption length, hashtag count, register | The subject |
| To avoid | Copy pasted across channels | Inventing a new content strategy |

## Repurposing

A matrix fixes the size and caption for each destination of a 1080×1080 square feed post. On Facebook it becomes 1200×630 and keeps its message, with hashtags cut to 2. On LinkedIn it is 1200×627, loses its hashtags altogether and is reframed to the business outcome. As a Story or Reels cover it measures 1080×1920 and takes a shorter caption of one line plus a sticker prompt. In a newsletter it is a 600×400 block acting as a section header, with no call to action (CTA) of its own. The first slide of a carousel may also stand alone as a 1080×1080 feed post, but it must be self-contained and cannot assume slides 2 and later.

The skill names a giveaway for careless reuse: "LinkedIn copy that reads like an Instagram caption is the tell that a post was pasted across channels."

## Extending

Extension relies on knowing what worked. Where analytics are not connected, Claude asks the owner which posts they liked, something the skill treats as a real signal obtained for the price of one question.